"Deprecated and Contradictions" is a troubleshooting page in the Zoom plugin for Claude, which lives at `partner-built/zoom-plugin` in the anthropics/knowledge-work-plugins GitHub repository. The page belongs to the Electron part of the plugin's Meeting SDK skill. It records four issues observed from crawled Zoom docs and the provided SDK package context: contradictory Electron version guidance, deprecated modules, feature availability caveats, and a Python build toolchain caveat. Each issue is paired with a recommended action.